A Claude Platform workspace with no custom spend or rate limit is still bounded, because it takes the same limits as its organization. Giving several workspaces generous individual limits doesn't create extra capacity either: however large the sum of those workspace limits becomes, usage stays subject to the cap above them. That cap, which is always in force, is the set of organization-wide limits.